A parking-garage operator's alert summarizer is written in Go, and its developer holds an Amazon Bedrock bearer token but not the option names for redirecting the ordinary client. For Claude in Amazon Bedrock on the `bedrock-mantle` endpoint, the base URL is `https://bedrock-mantle.{region}.api.aws/anthropic`, and the token goes where the API key normally would:

```go
client := anthropic.NewClient(
	option.WithBaseURL("https://bedrock-mantle.us-east-1.api.aws/anthropic"),
	option.WithAPIKey(token),
)
```

Here `token` holds the bearer token. Other compiled languages follow the same idea. Java calls `.baseUrl()` and `.apiKey()` on `AnthropicOkHttpClient.builder()`, C# sets `BaseUrl` and `ApiKey` on `AnthropicClient`, and Rust calls `.base_url()` and `.api_key()` on `Client::builder()`. In each language this route is limited to bearer-token authentication, so SigV4 request signing is not possible with it.